Pooling, capacity and networking are yours to manage when you host the sandbox for Claude Managed Agents, so the API offers no config sub-fields for them. What remains is a single key, `type`, set to `"self_hosted"`. With the Anthropic Python SDK, you pass it together with a name to the beta method `client.beta.environments.create`:

```python
environment = client.beta.environments.create(
    name="self-hosted",
    config={"type": "self_hosted"},
)
```

Here `client` is an `anthropic.Anthropic()` instance.